**Design note: which credential does what in a synced Claude plugin marketplace**

An organization plugin marketplace on a Claude Team or Enterprise plan can follow a Git repository. Access failures are easier to diagnose once each credential is matched to its job.

**GitHub uses two identities.** The personal GitHub token of the person connecting the repository is checked first, to confirm that they have access. The sync then runs with the installation token of the Claude GitHub App, so the app must be installed in the repository. If a repository is missing from view at connection time, make sure the app is installed there.

**Automatic sync asks for more than manual updates.** Switching on "Sync automatically" creates a webhook on the repository. That step needs admin-level access to the repo through the personal GitHub connection, and it needs the app's Webhooks (Read & Write) permission. On older installations the permission may still be awaiting approval, and GitHub displays "Claude is requesting updated permissions" until a repository or organization admin grants it. A gap on either side explains why manual updates can succeed while the toggle reports "Cannot access repository." For the admin gap, a repository admin can enable the toggle, or the person's GitHub access can be upgraded.

**GitLab relies on a token stored in a configuration.** GitLab configurations live in Organization settings > Git providers. When an error opens with "Access denied" or "Authentication to … failed," the stored token is revoked, expired, or short of a scope or role that the setup requires. The remedy is a new token, pasted into the configuration through Edit > Access token.